**Q: Our dev environment is heavily customized, and getting any new tool running takes effort. We've paid for Claude Code access, but few people have started using it. Where should we focus?**

Focus on installation. For an organization with a custom development environment, creating a "one click" way to install Claude Code is key to growing adoption across the organization. Build that simple install path for your own environment, then share the installation instructions and have team members install Claude Code and authenticate with their credentials.

After people have it running, encourage them to begin with guided usage of Claude Code, such as asking questions about the codebase or working on smaller bug fixes and feature requests.